The only prompt wording that separates a pressured run from a stock run in the Claude Cookbook's multi-agent latency example is one sentence: "Time matters here: do not spend time that can be avoided, and the earlier a correct result is obtained, the better." It is attached to tasks and briefs, never to system prompts. The system prompts in this Python notebook, `LEAD_SYSTEM` for the agent that delegates and `HELPER_SYSTEM` for the agents it spawns, stay silent about time in all three arms: no clock, pressure and budget.